**Worked example: following two rolls through an MCP App**

An MCP App is interactive UI that an MCP server renders in a Claude conversation. This trace uses the JavaScript `roll_dice` tool from the MCP Apps quickstart. To link it to a UI, the developer swapped `server.registerTool(` for `registerAppTool(server,` from the MCP Apps SDK, added a `_meta` entry, and added `structuredContent` to the result:

```js
const DICE_UI = 'ui://quickstart/dice';

registerAppTool(
  server,
  'roll_dice',
  {
    title: 'Roll dice',
    description: 'Roll `count` dice with `sides` sides each. Returns each roll and the total.',
    inputSchema: {
      sides: z.number().int().min(2).max(100).describe('Number of sides per die (2-100)'),
      count: z.number().int().min(1).max(10).default(1).describe('How many dice to roll (1-10)'),
    },
    _meta: { ui: { resourceUri: DICE_UI } },
  },
  async ({ sides, count }) => {
    const rolls = Array.from({ length: count }, () => 1 + Math.floor(Math.random() * sides));
    const total = rolls.reduce((a, b) => a + b, 0);
    return {
      content: [{ type: 'text', text: `Rolled ${count}d${sides}: [${rolls.join(', ')}] total=${total}` }],
      structuredContent: { sides, count, rolls, total },
    };
  },
);
```

**First roll.** The tool is called with `sides: 6` and `count: 2`. A host that supports MCP Apps finds `ui://quickstart/dice` in `_meta.ui.resourceUri`, fetches that resource, and renders its HTML in a sandboxed frame.

Suppose the dice land on 3 and 5. The UI reads `{ sides: 6, count: 2, rolls: [3, 5], total: 8 }` from `structuredContent` and draws two dice. A host that doesn't render UI uses the `content` text, `Rolled 2d6: [3, 5] total=8`.

**Second roll.** The person clicks **Roll again**. Here `app` is the SDK's browser client, `lastArgs` holds the latest arguments, `show` draws a result, and `$` finds an element by ID:

```js
$("again").onclick = async () => show(await app.callServerTool({ name: "roll_dice", arguments: lastArgs }));
```

The call travels through the host to the server tool, and the UI renders the result that comes back.